# Four mistaken assumptions about the Claude Tag API

The Claude Tag API is a beta API for Claude Enterprise organizations. It changes and audits the settings of Claude Tag, the product in which Claude replies in a Slack thread after being mentioned in a channel. Each assumption below sounds reasonable and is wrong.

**"The key stops working when its creator leaves."**
An Enterprise Admin API key is the organization's, so it outlasts the person who created it and goes on working after that person is gone. Treat it as a long-lived secret: don't share it, and don't commit it to source control.

**"Read-only mode freezes every setting against human edits."**
Claude Tag read-only mode stops most manual changes, not every one. It helps because a person editing in claude.ai or Slack can otherwise override a value that a script set through the API, simply by making the later change. Plan for some manual changes to remain possible with the mode in use.

**"Removing a channel is a temporary off switch."**
Taking a channel out of Claude Tag is permanent. The channel's sessions and its memory are deleted by the removal, and you can't undo it. Whether Claude is on in a channel is a separate matter, stored in the `enabled` setting; a value of `null` there means the channel inherits it.

**"Being a Claude Enterprise organization allows every request type."**
Claude Enterprise status is required, but there is an exception to full use. Under a restricted compliance configuration, such as zero data retention, an organization can send the Claude Tag API nothing except `GET` and `DELETE` requests. A script that depends on other HTTP methods isn't usable by such an organization.